**Q: We've got the same fund showing up on two platforms, and sometimes the client's export too. How does alts-brief keep that from turning into duplicate lines?**

The fund stays a single row. In the position table of the alts-brief skill, part of Anthropic's Claude for Financial Advisors plugin, a fund reported more than once, whether by platform reads or by an export the advisor hands over, is still one row. Figures at different as-of dates each appear in the cell with their own source and as-of date. A figure agreed on at the same as-of date is written once, with every source that gave it. One exception applies: if one source rounds a net asset value (NAV) that the other states in full, both are shown.